**List Events: session status events in Claude Managed Agents (beta)**

The List Events endpoint of the Claude API's Managed Agents beta, `GET /v1/sessions/{session_id}/events`, can return four events that report a session's status:

- `session.status_running`: the session is actively running and the agent is working.
- `session.status_idle`: the agent has paused and awaits user input.
- `session.status_rescheduled`: the session is recovering from an error state and is rescheduled for execution.
- `session.status_terminated`: the session has ended, through either an error or completion.

Each of these events has an `id` and a `processed_at` timestamp.